`client_id` is an optional field of the Azure `provider_config` in the Claude API endpoint `POST /v1/organizations/external_keys`, holding an Azure AD application (client) ID. Omitting it means Anthropic's multitenant app is used. Provide it only if a single-tenant app registration in the customer's directory is being used, as in this config:

```json
"provider_config": {
  "type": "azure",
  "key_name": "<key name within the vault>",
  "tenant_id": "<Azure AD tenant ID>",
  "vault_uri": "https://{vault-name}.vault.azure.net",
  "client_id": "<Azure AD application (client) ID>"
}
```